"Sync now" appears next to Directory sync (SCIM) on the Organization and access page of a Claude organization's settings. Clicking it triggers a sync that provisions accounts for users who have not yet been added as members. It is the follow-up step when users were assigned correctly and listed in the SCIM directory but were not added: first make seats available, then click "Sync now." In Claude, SCIM is offered on Enterprise plans.